**Q: What fields does each entry have when I list memories through Anthropic's Terraform provider?**

The `anthropic_beta_bedrock_memories` data source returns its results in `items`, and each item has ten read-only fields. Three describe the text: `content`, `content_sha256` and `content_size_bytes`. Three are identifiers: `id`, `memory_store_id` and `memory_version_id`. Two are timestamps: `created_at` and `updated_at`. The last two are `path`, the memory's location within the store, and `type`. The `type` field takes one of two values, `memory` or `memory_prefix`. Items of type `memory_prefix` group deeper memories when you list only direct children by setting `depth` to `1`.